**Questions from a developer moving to Claude Code 2.1.331 on Windows with VS Code**

*Is there anything to check before upgrading?*
Yes, if the machine has managed settings in the Windows registry. Start-up with such settings changed in 2.1.331, and the changelog says to check them first. An `HKLM` (machine-wide registry) policy takes precedence over `managed-settings.json`, and a broken value can stop the start.

*How can I tell whether Claude Code reaches the API?*
Run `claude doctor` and read its new API connectivity section. It states whether the API is reachable, showing the HTTP status or the error, or it says why the test wasn't run.

*Why did Down then Enter answer No when I ran `/clear` in a subagent's view?*
That question now lists Yes first while still starting on No, so the key sequence answers No. The questions for `/compact` and `/rewind` in a subagent's view changed in the same way, as did the one for stopping auto-connect in `/ide`.

*What is the quick way to pass along a failing test?*
Use "Fix with Claude Code" in the test peek or the Test Results view, which puts the problem into the chat box. It is also a quick fix on errors and warnings.

*Is there an entry for merge conflicts?*
"Resolve Merge Conflicts" is in the conflicted file's editor title and in Source Control's Merge Changes group.

*How do I attach notebook cells and changed files?*
The notebook cell menu has "Add Cell to Chat", which includes the cell's outputs or error. Changed files in the Source Control view have "Add to Chat" in their right-click menu. The @ file menu now begins with files from open editor tabs, the most recently used first.